**Q: Today's yield means little to me without knowing where it has been. Does the LSEG plugin's `/macro-rates` dashboard compare current levels with the past?**

It has a step for that, called historical yield context. The `/macro-rates` command in the LSEG Financial Analytics Plugin tells Claude to call `tscc_historical_pricing_summaries` for the benchmark yield RIC, the identifier of the benchmark yield instrument. The call uses the user's timeframe, which is optional and defaults to 3Y. From that history, Claude is to assess two things: where current yields sit within their historical range, and which direction the trend is heading. The result appears as the historical context part of the finished dashboard.